A SWOT analysis, a set of OKRs, a lesson plan, a meeting agenda or a concept map can each be worked through visually as a mind map with the help of an AI assistant. MindMeister lists these, among other planning frameworks, as things its MCP server enables once the assistant has been authorized to act on the user's MindMeister workspace.